A deploy job aimed at a staging workspace cannot act there with its federated token until the identity behind the token has joined that workspace. In Claude Platform's Workload Identity Federation, that identity is a service account (`svac_...`). Only the organization's default workspace includes every service account automatically. For staging, or any other non-default workspace, add a membership through the Admin API path `/v1/organizations/service_accounts/{service_account_id}/workspaces`, using an `org:admin` OAuth token.